**Inscribe's mission, as its leadership puts it?**

Conor Burke, CTO and co-founder of Inscribe, stated it this way in Anthropic's case study on the company: "We aim to create instant trust in financial services and unlock superhuman abilities for risk teams with AI." Inscribe pursues that aim with AI Risk Agents, which run on Claude and automate fraud detection, document verification, and risk analysis for banks and fintechs. The case study adds that the goal called for an AI solution able to automate tasks while maintaining strict data privacy and security standards, since the financial sector is highly regulated.